If `anthropic-ai/sdk` has not reached 1.0.0 after a `composer update`, the project's version constraint is the place to look: that command on its own does not go beyond the current constraint. Version 1.0.0 is the one a PHP application needs for Claude API version `2026-10-21`, and this command installs it:

```bash
composer require "anthropic-ai/sdk"
```

Skip the upgrade for calls to a model numbered 4.6 or lower on Amazon Bedrock, where `2026-10-21` is limited to Claude 4.7 and later models.